Sofia, a release engineer, added the allow rule `Bash(git *)` so that version-control commands would stop interrupting her. Today Claude Code, running in Manual mode, asked for approval of a long, tangled shell line that included `git`, and she suspects her rule is being ignored.

The rule is intact, and two safeguards explain the prompts she sees. In Manual mode, Claude Code asks before running any Bash command that it can't fully analyze, and an allow rule covering only part of the command doesn't skip that question. Manual mode also uses fail-closed matching, which means a command that matches no rule requires approval by default.

There is one exception to the analysis prompt. Sandboxed commands in auto-allow mode can run without it. Sandboxing isolates a Bash command's filesystem and network access, and Sofia configures it with `/sandbox`.